**`validate`, `/reload-plugins`, `/plugin`, `list`: the debugging order for Claude Code plugins**

`claude plugin validate <path>` is the first check to run when an edit to a Claude Code plugin doesn't appear, and three more follow it in order:

1. In the shell, `claude plugin validate <path>` checks the manifest and frontmatter.
2. In the running session, `/reload-plugins` applies edits made on disk.
3. In that session, `/plugin` shows the **Installed** and **Errors** tabs.
4. In the shell again, `claude plugin list` prints load status or the load error.

Each step reveals what Claude Code did with the plugin.